A continuous-improvement engineer reviewing a published dashboard wants to know what standards it must meet before he trusts a header count. Under the Claude for Manufacturing plugin's rules, a published dashboard is still a page the plugin produced, so every page rule applies.

It uses the house style from `artifact-style.md`, with no new palette. The freshness banner comes first and is never a footnote; only a safety-flagged record or a blocked safety status sits above it. Following `computed-figures.md`, every number on the page, including each trend point and each count in the header, is printed from a computation listed in the figures block. Every count also has an example row. To check the header count, he finds its computation in the figures block and looks at its example row.